**Decision guide: what to show users while Claude thinks (Claude API)**

With thinking, Claude reasons through a problem before answering. The request's `thinking` field controls it, and its `display` setting decides how much reasoning text comes back. Each model treats the field's values in its own way and has its own display default, and some limits apply once thinking is in use. Many models default to `"omitted"`, so set `display` explicitly:

```json
"thinking": {"type": "adaptive", "display": "summarized"}
```

`"adaptive"` lets Claude skip thinking on requests it can answer directly, so some responses have nothing to show. Models with only extended thinking, which is deprecated, reject it.

**To show the reasoning, then the answer,** use `"summarized"` and stream. The interface prints the summary as it arrives and the answer afterwards. On Claude Opus 5.6 and Claude Sonnet 5.6, each summary arrives only after the reasoning ends, no request setting changes that, and a block can still be empty.

**To show what Claude is working on,** use `"titles"` in place of summaries. It is in beta and needs `thinking-display-titles-2026-12-01`. Only streaming requests get titles, and not every block gets one.

**To show progress,** stream an estimated token count, which is also in beta.

**To show only the answer,** use `"omitted"`. Thinking blocks then carry a signature and no text.

Whatever is displayed, a response can hold two kinds of thinking content: `thinking` blocks and `redacted_thinking` blocks. Select blocks by `type`, read the answer from `text` blocks, and send both thinking kinds back unchanged in later requests. When streaming, assemble the message with the SDK's helper so that the `signature_delta` event is kept.